Telling an agent that a call failed is different from telling it what to do next, and one sample evaluation recorded an agent raising that gap. It found a tool's errors useful for spotting syntax problems, yet lacking any direction on correcting them. For cases where a requested function was unavailable, it wanted the message to propose an alternative. These comments concern the demonstration `calculator` tool and appear in the agent feedback of the Claude Cookbook "Tool evaluation" sample report, from the Python notebook published September 10, 2025, that selects `claude-sonnet-4-6`.